A backend engineer at a logistics firm logs every response from the beta Messages API (`POST /v1/messages`) and finds no sign that earlier thinking blocks were ever removed from a prompt. He concludes that nothing is being dropped, but his logs cannot show that.

The report of removed blocks is the `input_transformations` array in the response, and it requires a beta header:

```
anthropic-beta: thinking-binding-controls-2026-08-01
```

Without the header, the API can still remove blocks from the prompt, and it won't report them. A missing field therefore proves nothing. With the header set, models that support extended thinking always return the array, even when it is empty (`[]`). The engineer should add the header to his requests and log the field on every response. An empty array then means there was nothing to report for that request.